A commercial contracts manager keeps discovering that signed vendor deals departed from company positions without anyone approving it. Meanwhile, an employment lawyer down the hall must find the severance and non-compete terms in dozens of executive agreements. Each has a matching artifact, an interactive tool, in the Claude for Legal gallery. Playbook deviation board checks contracts against the company's standard terms, flags every clause that differs, and sends that clause to the person who approves exceptions. Tabular review builds a table from a set of contracts, with the terms the user asks about, such as severance or non-competes, and links each entry to the exact contract language so the lawyer can read the wording directly.